Thirty minutes is how long Claude's authorization request lasts when someone signs up for your product while adding your connector, a flow that belongs to the beta for signing in with Claude. The saved copy of the request lives in the browser session and must survive until you complete it. Some servers reset the session when a person logs in, and those need to move the saved request to the new session. The time limit and the session together shape your sign-up steps for new accounts, which should be brief and stay in that browser session.